"Can read and make changes" is a notice that may appear on the sheet where a user taps "Allow" for a custom widget in Claude for iOS, a widget that Claude makes in a chat (beta on Pro, Max, and Ultra). It means that tapping a button in the widget can change things in the connected app, such as archiving an email. Claude can check a widget's actions for safety, and these checks count toward the user's usage limits.